Priya runs operations for a small architecture studio, where every project already lives in ClickUp. She uses Claude for drafting and planning, and she wonders whether the two can be linked so that she stops copying details back and forth by hand.

ClickUp has a listing in the Claude marketplace on claude.com, at https://claude.com/marketplace/plugins/clickup. The tagline on that listing reads "Project management & collaboration for teams & agents," which names both human teams and AI agents as its audience. To start connecting ClickUp, Priya opens the listing and selects the "Add to Claude" option, which opens in a new tab. The same page describes what the ClickUp connector does and names the tools that it provides.